**Q: Just checking: the tags and lock icons in a litigation-legal chronology still need an expert's review before they feed a brief, correct?**

Correct. The working chronology template in the chronology skill of Anthropic's claude-for-legal litigation-legal plugin includes a note near the top about this. It describes the significance tags (🔴/🟡/⚪, for Key, Relevant and Background) and the privilege flags (🔒) as first-pass reads. They require `[SME VERIFY]`, the marker for items needing counsel's judgment, before use in any external work product. The examples it names are briefs, a statement of facts (SoF), a board memo and an outside counsel deliverable.